`anthropics/claude-cookbooks` is the GitHub repository that hosts the sample PDF for Anthropic's Python legal summarization example, at the path `capabilities/summarization/data/Sample Sublease Agreement.pdf`. The document is a publicly available sublease agreement from sec.gov, and the Claude Cookbook's summarization recipe uses the same one. The example replaces the spaces in the URL and downloads the PDF into memory:

```python
from io import BytesIO
import requests

url = "https://raw.githubusercontent.com/anthropics/claude-cookbooks/main/capabilities/summarization/data/Sample Sublease Agreement.pdf"
url = url.replace(" ", "%20")

response = requests.get(url)
pdf_file = BytesIO(response.content)
```